`https://echo.<your-tunnel-domain>/mcp` is the routed URL of the sample MCP server in a Docker Compose deployment of Claude Platform MCP tunnels (research preview). Its `echo` subdomain matches the route in the proxy config that targets the sample server:

```yaml
routes:
  echo: http://hello-mcp:9000
```

Calling an upstream MCP server (one that the proxy routes to) from Anthropic's side is how the deployment is verified end to end, and this URL is the one to call when the sample server is your upstream.